**Q: Some Python samples for the Claude Messages API pass `content` as plain text, and others pass a list. Which is correct? And what else does a basic call set?**

A: Both forms are valid. In a request, a message's `content` can be a string or an array of blocks, and a string is enough for a simple text prompt. A basic call sets three things: `model` (the model ID), `max_tokens` (the limit on the response's length) and `messages` (the conversation). With the `anthropic` Python SDK and Claude Opus 5.6:

```python
import anthropic

message = anthropic.Anthropic().messages.create(
    model="claude-opus-5-6",
    max_tokens=1024,
    messages=[{"role": "user", "content": "Hello, Claude"}],
)
print(message)
```

The returned message holds its `content` as an array of blocks, such as a `text` block with Claude's reply.